**What `ToolError` accepts (Anthropic TypeScript SDK)**

`ToolError`, the error that a tool throws so the beta tool runner reports a failure to the model, takes its content in one of two forms. The first is an array of content blocks, which can combine text with an image showing what went wrong. The second is a simple string. From a browser or computer toolset, only the text blocks reach the model.

```ts
throw new ToolError([
  { type: 'text', text: `Failed to screenshot ${input.url}: ${e.message}` },
  { type: 'image', source: { type: 'base64', data: errorScreenshot, media_type: 'image/png' } },
]);

throw new ToolError('Invalid input: URL must start with https://');
```